Ravi's script has retried the same session five times, and each attempt to attach a bucket folder fails the same way. He uses Claude Managed Agents on Amazon Bedrock (beta API), and the `session.error` event has the type `mount_path_conflict_error`.

The error means the `mount_path` of an `s3_mount` or `s3_object` sits at, above, or under a mount that the sandbox already holds. One case is exempt: an `s3_object` placed under storage kept for this session alone, such as AgentCore session storage, does not count as a conflict.

Its `retry_status` is always `exhausted`, and retrying can never clear it. Ravi has two fixes: create a new session with another path, or change the sandbox. The error can end a running turn with `retries_exhausted`; an already idle session keeps its stop reason and gets no `session.status_idle` event.